**A year of add-ons and constant denials**

Rafael has installed Claude Code more than once, collected MCP servers and plugins he barely remembers, and keeps seeing harmless read-only commands denied. He plans a weekend of manual cleanup.

Typing `/doctor` at the Claude Code prompt runs a setup checkup that covers this ground:

- **Installation health:** duplicate or leftover installs, `PATH` problems, unparseable settings files, and whether a newer version is available on his release channel.
- **Extensions:** unused skills, MCP servers and plugins compared with their context cost, plus slow hooks.
- **Permissions:** an offer to make auto mode his default permission mode and to pre-approve read-only commands that keep getting denied.

Claude reports what it finds first and asks Rafael to confirm before changing anything.